**Q: I'm about to wire task budgets into our Claude API service. What prerequisites could block me?**

Check three things before you write code.

1. **Model support.** Task budgets, which show Claude a token budget so that it paces its own work, are a beta feature, and not every current Claude model has them. Confirm availability for the specific model your service calls.
2. **Streaming.** The feature carries a streaming requirement, so review how your service sends its requests.
3. **The floor.** There is a documented minimum, and a budget below that floor is rejected.

Clearing the floor doesn't make a value safe, since very tight budgets can produce refusal-like behavior. The budget is also advisory, so confirm on your own traffic that the model sticks to it.